Teams on Claude Platform on AWS can't plan provisioning automation around changing a workspace's rate limit overrides through the Admin API, because that capability isn't offered there. The unavailable feature is the workspace limit update in the Rate Limits API, the `POST` request to `/v1/organizations/workspaces/{workspace_id}/rate_limits/{rate_limit_id}` that carries a `limits` array for one rate limit group.